**Adding models without typing IDs in Claude Desktop on 3P**

Typing each model ID into the `inferenceModels` list is avoidable from Claude Desktop 20.10192.0 onward in third-party (3P) deployments, as long as both the provider and the credential kind support model discovery. Microsoft Foundry offers no discovery test, so an administrator enters the deployment names when Foundry deployments are named differently. On supported setups, the procedure has two steps in the in-app configuration window: click **Test model discovery**, then select the discovered models in the **Choose a model** menu beneath the model list.